**Editing your own settings won't unblock a model**

Claude Code told Wen, a data analyst, that it can't start because her organization blocks the default model. She tried a workaround, adding the model to an allowed list in her personal settings file, and got the same exit.

That workaround can't succeed. The block comes from managed settings, which the organization deploys, and a user's own settings files can't widen a managed `availableModels` or `deniedModels` list. Wen's step is to send the message to her administrator.

The administrator then makes one of two changes:

* Add a model that users can run to `availableModels`.
* Narrow the `deniedModels` entries that block every fallback model.

This exit occurs only when managed settings block both the model that Claude Code's Default option resolves to and every model it could step down to, in a session that would start on Default.